A game studio connects Claude to its internal bug tracker, and an operations engineer plans to bump the version number of the existing install on Friday. Opening the page for this Claude Enterprise MCP tunnel in claude.ai, under **Organization settings > Tunnels**, he finds a banner: "This is a beta tunnel".

That banner changes the plan. It means that the tunnel runs Helm chart 2 (or earlier) or the research preview's Docker Compose file. Such a tunnel can't be upgraded in place, so it has to be replaced. The engineer leaves the old install's chart untouched and keeps the old tunnel working. Next to it he sets up a new tunnel under the name `mcp-tunnel-3`, with its files in their own directory, and follows the Helm or Docker Compose setup through the test tool call.